**Bash execution in Claude Code slash commands**

Bash execution is the feature that lets a Claude Code slash command run bash commands inline, gathering context dynamically before Claude processes the command. The command-development skill in Anthropic's plugin-dev plugin suggests it for including dynamic context such as git status or environment variables, for collecting project or repository state, and for building context-aware workflows. For complete syntax, working examples and best practices, the skill's SKILL.md directs readers to the bash execution section of `references/plugin-features-reference.md`.